**Getting shorter answers and less over-explaining**

When responses run longer than a product wants, or keep explaining more than needed, the fix lies in the prompt. Showing the model samples of suitably concise communication tends to beat listing things to avoid or showing bad samples. For a general cut in length on Claude Sonnet 5, a developer can add a verbosity instruction like this one:

```text
Provide concise, focused responses. Skip non-essential context, and keep examples minimal.
```